Kenji builds the front end of a staff portal for a cosmetics seller and is writing the handler that decides what to draw for each item arriving from the back-office assistant's stream.

The merchant agent runtime in Anthropic's `commerce-agents` repository (`merchant_agent_runtime`) yields events whose types are listed in `commerce_common/streaming.py`. Four of them shape his interface:

- `ui` carries a validated, enriched payload.
- `ui_partial` carries a component while the call producing it is still streaming.
- `change_update` carries a change's whole record each time the change moves; a successful `stage_*` call, which stages a change, also sends the preview card.
- `progress` carries the analysis delegate's status lines while the `run_analysis` tool runs.

Since `change_update` brings the whole record, Kenji can replace what he shows for that change instead of patching individual fields.